Priya is building an internal finance dashboard and wants to know which operations she can script when colleagues ask for a higher spending cap. The Claude API's beta organization Spend Limit Increase Requests resource covers this with four endpoints, all under `/v1/organizations/spend_limit_increase_requests`:

```
GET  /v1/organizations/spend_limit_increase_requests
GET  /v1/organizations/spend_limit_increase_requests/{spend_limit_increase_request_id}
POST /v1/organizations/spend_limit_increase_requests/{spend_limit_increase_request_id}/approve
POST /v1/organizations/spend_limit_increase_requests/{spend_limit_increase_request_id}/deny
```

The first lists requests, most recent first, and the second retrieves one request by its ID. The two `POST` endpoints act on pending requests: one approves and the other denies. Her dashboard can use the list endpoint for its overview, the get endpoint for a detail view, and the approve and deny endpoints behind two buttons.